A crossed-out memory icon next to a chat title in Claude on the web or Claude Desktop means memory was switched off for that conversation before it began. No icon appears on chats where memory is on. The choice can't be made or reversed midway: after the first message goes out, the only way to get a different setting is to open a fresh chat. To produce a memory-off chat, begin a new one, open the "+" menu in the message box, click "Memory" so it's off, and only then send your opening message.